# SOX and controls documentation in Claude Cowork

Among the finance use cases for Claude Cowork is SOX and controls documentation, estimated at 10 minutes. Starting from the notes taken during a process walkthrough, Claude drafts three documents: a process narrative, a flowchart, and a risk and control matrix (RCM), the table that maps each risk to its control, owner and frequency. The setup has three parts.

**The Finance plugin.** This plugin covers finance and accounting workflows, ranging from journal entries and reconciliation to financial statements and variance analysis, and it helps speed up audit prep and month-end close. It ships with close and compliance skills meant as a starting point. One of them is `/sox-testing`, which generates SOX sample selections, testing workpapers and control assessments. The skill arrives already structured to list the controls to test and to build the workpapers.

**Connectors.** Claude can do more when it works directly with a team's systems. Users add one connector for each tool they want Claude to use, and they control permissions and access.

**The working folder.** Input files go together in a single folder on the user's machine: walkthrough notes, the prior-year narrative, the RCM template and system screenshots. The user then gives Claude access to that folder in the Claude desktop app. The folder serves as both input and output, since Claude reads the files there and writes the narrative, matrix and flowchart back to the same place.